Kofi's desktop client shows a friendly "this item is gone" notice when a server reports a missing file. To make that work he kept a growing list of error numbers, adding one whenever a server in another language surprised him.

His list is the problem that Model Context Protocol (MCP) proposal SEP-2164, created on 2026-01-28, set out to solve. MCP SDKs disagreed on the error code for a missing resource, using `-32002`, `-32602`, `-32603` or `0`. Clients could not reliably detect the condition across implementations, and one that needed to tell "resource not found" apart from other errors had to handle every variant.

The proposal standardized on JSON-RPC code `-32602` (Invalid Params). During the transition, it says clients SHOULD treat both `-32602` and `-32002` as resource not found, so Kofi keeps those two checks.